**Status of the three Claude Opus 5-series models**

*My lead claims only the newest Opus 5 release is supported and the other two are on their way out. True?*

No. `claude-opus-5`, `claude-opus-5-5` and `claude-opus-5-6` all hold Active status, Anthropic's label for a model that is fully supported and recommended for use. None has a deprecation date.

What separates them on the lifecycle is the tentative retirement date on Anthropic-operated platforms:

- `claude-opus-5`: not sooner than July 24, 2027
- `claude-opus-5-5`: not sooner than September 22, 2027
- `claude-opus-5-6`: not sooner than December 21, 2027

Amazon Bedrock and Claude Models on Google Cloud (Google managed) are partner-operated, so status and dates can differ there.